The `start` skill of the partner-built Zoom plugin for Claude, in anthropics/knowledge-work-plugins, has a list headed "Supporting Zoom References" with eight entries: `general`, `rest-api`, `meeting-sdk`, `video-sdk`, `webhooks`, `websockets`, `oauth` and `zoom-mcp`. The list comes with a condition, worded "Use these only after selecting the workflow". Claude is therefore told to pick the route for the request first and consult these references afterward.